**Q: Our de novo miniprotein has fewer liability motifs and better charge balance than anakinra. Can I tell the review group it's the more developable molecule?**

The binder-gauntlet back-tests page rejects that reading. De novo designs look clean on liabilities and charge balance partly by construction; the page calls that real, and says it is not "more developable than anakinra". It also states that no validated computational developability rule set exists for de novo miniproteins. Solubility, expression, aggregation, stability and protease resistance are measured properties, so computed descriptors can flag risks in them but cannot clear them. The comparison only shows whether a design sits inside or outside the computed ranges spanned by small proteins that reached patients.